**Scope of the message thread data handling terms**

The data handling terms of message threads, a beta Claude Platform feature that holds a conversation on the server between turns, name a single applicable endpoint: `/v1/messages` with `thread`. A request falls under them when its body includes a field such as:

```json
"thread": {"type": "create"}
```

Those terms are "Not eligible" for zero data retention, "Not eligible" for HIPAA, encrypted in-memory holding, and deletion no more than 1 hour after the thread's last use.